Use of Anthropic's web search functionality is an example of something that falls outside the agreement Anthropic offers to customers of its HIPAA-eligible services. That agreement, the Business Associate Agreement or BAA, would not apply to web search. The exclusion is one case of a broader rule: accepting the BAA means meeting certain configuration requirements and working within limitations on the features and integrations that are available.